A year-over-year comparison usually needs no second filing, because the same XBRL statement tends to include a column for the prior period. The Research Desk workshop's `edgartools-sec-data` skill directs the agent to compare against that column. With `edgartools`, the income statement, balance sheet and cash flow statement arrive as pandas-friendly tables from `income_statement()`, `balance_sheet()` and `cashflow_statement()`. These are called on `tenk.financials` (with `tenk = filing.obj()`) or, for the latest annual figures, on `company.get_financials()`.

```python
from edgar import Company

company = Company("NVDA")
financials = company.get_financials()
income = financials.income_statement()
```